# How MCP Apps came to be

MCP Apps is the official extension of the Model Context Protocol (MCP) for interactive user interfaces. It brought together two earlier approaches, MCP-UI and the OpenAI Apps SDK, which were unified in SEP-1865. A SEP is a proposal submitted through MCP's SEP process, and SEP-1865 is the foundational one for MCP Apps. It was proposed on 2025-11-21.

The MCP Apps Working Group, which defines, evolves and maintains the extension, met for the first time on 2025-12-17, less than a month after the proposal appeared. Two milestones followed in January 2026. The initial stable extension specification was published on 2026-01-26, and SEP-1865 was marked Final two days later, on 2026-01-28. The group's initial charter came last in this sequence, on 2026-05-21, about five months after the group had begun meeting.

Both the specification and the SDK live in one GitHub repository, modelcontextprotocol/ext-apps. The SDK package carries a matching name, `@modelcontextprotocol/ext-apps`.

The working group measures its success partly by portability. One of its criteria is that MCP Apps can run unmodified across multiple major hosts, so that an author does not have to change an app for each one. A broader criterion is that MCP Apps is the standard UI layer of the agentic web. These are goals that the group set for itself in its charter, and they describe what success would look like rather than a finished result.